If a buyer names a decision date and the session clock shows a different one, Anthropic's claude-for-manufacturing plugin keeps the buyer's date, with the time marked not known. Otherwise the value is the moment in the conversation when the buyer stated which supplier bid they chose, including its time zone. This rule governs `decided_at`, a required field that the supplier-bid contract places on the selection record written by the `supplier-quote-request` skill.